The Claude API expects a single credential per request, so a gateway that receives both its own token and an API key must remove `Authorization` before passing the request on. On the client side, the Python v2 and TypeScript v1 SDKs for API version `2026-10-21` refuse a key and a token as two constructor credentials. The token stays the credential, and `X-Api-Key` is set manually in TypeScript's `defaultHeaders` or Python's `default_headers`.

```typescript
new Anthropic({ authToken, defaultHeaders: { "X-Api-Key": apiKey } });
```

```python
Anthropic(auth_token=token, default_headers={"X-Api-Key": api_key})
```